**Looking for an attach method under `external_keys`?**

A developer who has created and validated a customer-managed encryption key (CMEK) through `client.organization.external_keys` might expect to attach it there too. On Claude Platform, the Admin API handles attachment from the workspace side: the workspace is updated with the key's ID.

```python
workspace = client.organization.workspaces.update(
    "<workspace-id>", external_key_id="ekey_<id>"
)
print(f"external_key_id: {workspace.external_key_id}")
```

Here `client` is the Python SDK's `anthropic.Anthropic()`. The printed value is the ID of the attached key. Check both IDs before running it, because the attachment is irreversible and Anthropic can't recover protected data after the key is deleted.